**Proposal excerpt: a research assistant for transit planners (mid-September 2025)**

Our planners compare public ridership reports with internal studies. We propose an assistant built on Claude Sonnet 4 through the Claude API, with one platform feature assigned to each need.

**Reading public reports.** Agencies publish webpages and PDFs. The web fetch tool, which Anthropic launched in beta on September 10, 2025, allowed Claude to retrieve complete content from specified pages and PDF documents.

**Citing internal studies.** Our archive search will return search result content blocks, a feature introduced on July 3, 2025 for retrieval-augmented generation (RAG), where retrieved text supports the answer. Tools could return results with source attribution, and Claude cited them without further prompting, at a quality matching web search citations. We therefore budget nothing for the document workarounds that custom knowledge bases previously used.

**Processing data.** Version 2 of the code execution tool entered beta on September 2, 2025 as the replacement for the original tool, which handled only Python. It added Bash command execution and direct file manipulation, including code written in other languages.

**Holding many long reports at once.** Beta support for a 1M token context window in Claude Sonnet 4 arrived on August 12, 2025 on the Claude API and Amazon Bedrock. Vertex AI received the 1M token window on August 26.

**Risk.** Web fetch, code execution v2, and the 1M token window on the Claude API were all announced as betas, so we recommend a pilot with one planning group first.